**Browsing, reading and editing plugin marketplaces in Go**

A page of an organization's plugin marketplaces comes from GET /v1/organizations/plugin_marketplaces, typed in Go as `*pagination.PageCursor[anthropic.BetaPluginMarketplace]`. Appending /{marketplace_id} narrows the request to one marketplace, where GET reads it and POST changes it, with `*anthropic.BetaPluginMarketplace` as the result in both cases. Anthropic's Go SDK maps these three requests to the beta methods `List`, `Get` and `Update` on `client.Beta.Organization.PluginMarketplaces`.

```go
client.Beta.Organization.PluginMarketplaces.List(ctx context.Context, params anthropic.BetaOrganizationPluginMarketplaceListParams) (*pagination.PageCursor[anthropic.BetaPluginMarketplace], error)
client.Beta.Organization.PluginMarketplaces.Get(ctx context.Context, marketplaceID string, params anthropic.BetaOrganizationPluginMarketplaceGetParams) (*anthropic.BetaPluginMarketplace, error)
client.Beta.Organization.PluginMarketplaces.Update(ctx context.Context, marketplaceID string, params anthropic.BetaOrganizationPluginMarketplaceUpdateParams) (*anthropic.BetaPluginMarketplace, error)
```